A freelance mobile developer named Tomás wants to ship a recipe assistant quickly. His shortcut is to put his credentials inside the app and have each phone call Claude on Google Cloud's Vertex AI directly. He should not do this. An application using Claude on Vertex AI should never make API requests from client-side code, meaning code that runs in the user's browser or on the user's phone. The requests require secret credentials, and credentials placed in client code are visible to anyone. The correct design adds a server that Tomás controls and secures. The mobile app sends the cook's question to that server, the server makes the request to Vertex, and the generated text travels back through it. His server acts as a secure intermediary between the app and Vertex.